Debugging an order-tracking agent, Ines adds two tools and removes one in a single pass of her loop, then searches the traffic for three separate updates. She finds one.

That is how the Anthropic Python SDK tool runner delivers `add_tools()` and `remove_tools()` changes under the `inline-tools-2026-09-15` beta, which she passes in `betas`. Changes made while handling a message are sent together as one `role: "system"` message, in the order she made them, right after that turn's tool results. Changes made before iterating follow the initial messages.

A paused turn delays delivery: after `pause_turn` the turn is sent back as it came, and the changes go out with the request after that. Changes still waiting when the run ends are never sent, so an update that Ines makes while handling the final message won't appear in the traffic.